**Q: Do I have to bundle Anthropic's font with my MCP App so the text matches Claude? And how do I get it on my laptop while I'm developing?**

You don't need to supply Anthropic Sans yourself for use inside Claude. When an MCP App (an interactive interface in a Claude conversation) runs there, the host client delivers Anthropic Sans at runtime through style variables, the CSS custom properties that your app receives from the host. Local development is different: download the fonts from https://brand.anthropic.com/typography and install them on your machine. If you design from the MCP Apps Figma Community File, you'll see that it uses two typefaces, Anthropic Sans and Anthropic Serif.